**A coworker says "Another organization's External Storage" on workspace save always means making a new bucket. True for EFS?**

Only for one of the two settings. When you save a workspace with an Enterprise Frontier Safeguards (EFS, beta) customer-owned bucket and that's the sole failed check, see where the error sits.

Under **Sealed Safety Data storage**, your coworker is right. Pick a new bucket name, give it a key and roles of its own, and restart from **Connect storage** in the Claude Console. Under **Safety Case and Transcript storage**, contact your Anthropic account team instead.

Other failed checks are different: correct the cause and save the workspace again. If the cause isn't clear, your account team is the contact.